**Rate-limit accounting for fallback attempts**

Rate limits in server-side fallback, the Claude API beta that retries a refused request on another model, are counted one attempt at a time. An attempt is a single model's try at the request. Every attempt that ran is counted against the limits of the model that ran it, and a refusal earns no exemption. When a rate limit blocks an attempt, that attempt spends zero tokens, yet it still registers as one request.